**The VS Code extension's bundled copy of Claude Code**

The Claude Code VS Code extension has its own copy of Claude Code, which is for the chat panel. That copy doesn't add the `claude` command to your terminal. To run `claude` in any terminal, VS Code's included, install the standalone command-line interface (CLI). If your shell still can't find the command after that, verify your PATH.